A regular expression in a ski-resort concierge's logging layer pulls a location out of the last sentence of Claude API errors, because that layer receives error text and no response headers. Some days the match comes back empty.

The concierge runs Claude Fable 5.2 with preserved thinking's `prefix_mismatch_behavior` set to `"error"` (beta header `thinking-binding-controls-2026-08-01`). When a replayed `thinking` block no longer matches its conversation, the 400 text gives, in sentence form, the diagnosis that the unpublished `anthropic-thinking-prefix-mismatch` header carries. That suits code which never sees headers. It usually closes by naming the first changed path:

```text
Content that preceded this block when it was created is missing from this request, starting at `messages.2`.
```

That closing sentence varies with the kind of edit and is sometimes absent. The logger should store the whole message and treat the extracted path as optional.